**`MCP_TOOL_TIMEOUT` in Claude Code**

`MCP_TOOL_TIMEOUT` is an environment variable that limits how long a Model Context Protocol (MCP) tool call can run in Claude Code. It applies across servers and takes a value in milliseconds. With the variable unset, the limit is about 28 hours. A server that has its own `timeout` field in its configuration entry uses that value instead. This example sets a ten-minute limit:

```bash
MCP_TOOL_TIMEOUT=600000 claude
```